Writing up every ticket would bury her team's shared help library, so Ingrid, who maintains it for a telecom support group, needs a way to decide which answers deserve an entry.

The `/customer-research` skill in Anthropic's customer-support plugin names five signs that completed research is worth documenting in the team knowledge base:

- The question has come up before or likely will again.
- The research took significant effort to compile.
- The answer required synthesizing multiple sources.
- The answer corrects a common misunderstanding.
- The answer involves nuance that's easy to get wrong.

Ingrid can hold each finished piece of research against this list. An explanation that drew on product docs, old tickets and a chat thread qualifies because it combined several sources. A short note fixing a belief that many agents wrongly share qualifies too, even if it was quick to find.